Getting a recap of a team's weekly progress can be as short as asking Claude what the team got done this week, and Claude will give a summary. The question is asked after returning to a shared artifact, meaning a doc, tracker, or similar item created in a Claude chat and shared with teammates. Users can always come back to one later to ask such things.